**`tools[]` entries stay as first sent**

An entry in `tools[]`, the Claude Messages API array of tool definitions, should not be edited while a conversation is in progress. The edit restarts the prompt cache and invalidates the thinking blocks from earlier turns. Sending those blocks back returns a 400 on every account on Claude Opus 5.6, Claude Sonnet 5.6, Claude Fable 5.2 and Claude Mythos 5.2. Other models that run the same check may also return the error.